**Q: How long do saved subagent results last in the Claude orchestration mode example? I figured they expire, or get cleared once a run ends.**

They have no expiry, and finishing a run doesn't clear them. The Python example for the Claude API records each completed subagent result in a journal, a local JSON file keyed by prompt hash. An entry is served for that prompt on every later run until you delete the file, which is how you start fresh.

That persistence makes interruptions cheap: stop a fan-out of parallel subagents partway, launch it again, and only the subtasks that never completed are recomputed.

One limit is worth knowing. The journal deduplicates across runs, not within a single fan-out wave, so two identical prompts in the same wave aren't merged by it.